**`waitForSDK` for CDN loading of the Zoom Video SDK for Web**

`waitForSDK(timeout = 10000)` is a helper from the Zoom plugin's video-sdk/web skill, in Anthropic's knowledge-work-plugins repository. It handles a race condition: with the CDN build and `<script type="module">`, the Zoom Video SDK for Web may not be loaded yet. The helper polls every 100 ms until `WebVideoSDK` is defined and rejects with 'SDK failed to load' on timeout.

```javascript
function waitForSDK(timeout = 10000) {
  return new Promise((resolve, reject) => {
    if (typeof WebVideoSDK !== 'undefined') {
      resolve();
      return;
    }
    const start = Date.now();
    const check = setInterval(() => {
      if (typeof WebVideoSDK !== 'undefined') {
        clearInterval(check);
        resolve();
      } else if (Date.now() - start > timeout) {
        clearInterval(check);
        reject(new Error('SDK failed to load'));
      }
    }, 100);
  });
}

await waitForSDK();
const ZoomVideo = WebVideoSDK.default;
```